**`session.files_synced` needs a time limit**

`session.files_synced`, the preview event that a self-hosted Claude Managed Agents server sends after copying a turn's outputs, isn't sent when the turn changed no outputs. Give any wait for it a time limit, such as 5 minutes. Reaching the limit doesn't prove that there was nothing to copy, because the server might still be working. Check that you have every file before you delete the session, since deletion removes its outputs. The event requires the `self-hosted-files-2026-12-09` beta.